An Activity Feed event is open in a terminal at a dog-walking marketplace, and its `organization_uuid` field looks like a convenient value to paste into the setup of a new log check.

The identifier should come from somewhere else. `axt-verify`, Anthropic's verifier for the Access Transparency transparency log (beta), uses the UUID passed with `--org` to derive the log's origin, the fixed string `axt.anthropic.com/<your organization UUID>`. It rejects any checkpoint (the signed statement that commits to the log's entries) whose origin line differs. Compliance API responses are the thing under verification, so they cannot supply that UUID.

Take it from the Claude Console. For a child organization, switch to it in the account menu at the bottom of the Console sidebar, then open `platform.claude.com/settings/organization`. The parent organization's list of organizations in the Console shows it as well.